Turning Anthropic Human Review off, or operating under the beta EFS ZDR arrangement (Enterprise Frontier Safeguards zero data retention), narrows where agent sessions can run on Claude Platform. In those circumstances sessions run in only some workspaces rather than in all of them. The service affected is the one Anthropic operates for Claude Managed Agents, whose endpoints are `/v1/agents`, `/v1/sessions` and `/v1/environments`.